A telehealth scheduling company has an internal page listing each developer's daily Claude Code sessions. One engineer shows up on three rows for the same date, and a quick fix that keeps only the first row makes her totals too low.

Those rows aren't duplicates. In the Claude Code Analytics API (`/v1/organizations/usage_report/claude_code`), an actor, meaning a user or an API key, can have several records for one day. There is one record for each combination of `terminal_type`, `customer_type`, `subscription_type` and `is_remote` values. Working in `vscode` in the morning and `tmux` in the afternoon yields separate records, as does mixing local sessions with remote ones.

The page should group records by actor (`email_address` for a `user_actor`, `api_key_name` for an `api_actor`) and add them up to get each actor's daily totals.